Aircraft hobbyists ask a reference app one question at a time, but some answers mean reading several thick manuals, which fills the agent's context. The developer wants copies of the agent to share the reading.

In Claude Managed Agents (beta), this agent gets a roster, the list of agents it delegates to, with dynamic workflows off. Each copy reads in its own thread and only its report comes back. Workflows, agent-written programs that run many agents in phases, are on by default for this type, so they are disabled explicitly (Python):

```python
multiagent={
    "type": "multiagent_20261001",
    "subagents": {"type": "enabled", "predefined_agents": [...]},
    "workflows": {"type": "disabled"},
}
```

The copies read; they don't redo or grade the answer. If the owner instead asks for a team of helpers or specialists, that team has workflows enabled. Amazon Bedrock accepts only the `coordinator` type.